**Keeping the charts' environment key from expiring**

A self-hosted Claude Managed Agents install on Kubernetes needs operator action at least once during the final 60 days of its chart-created environment key. Change to the top directory of the archive for the release that is installed. A fresh key must be written, and then the dispatcher, which hands sessions to sandbox pods, must load it. Upgrading the `cma-server` Helm release handles the writing, and restarting `deployment/cma-dispatcher` handles the loading, in that order:

```bash
helm upgrade cma-server kubernetes/server/chart --namespace cma-server -f cma-server-values.yaml --wait
kubectl -n cma rollout restart deployment/cma-dispatcher
```